Hobbyists chatting with Claude about their fish tanks come across the connector of an aquarium water-chemistry log, but many have no account there. The developer wants them to get one on the spot.

Sign-up from a connector covers this. When a new user adds the connector from the Connectors Directory or a chat suggestion, a dialog box offers **Continue with Claude**, and the person can sign up for the aquarium log with Claude as part of adding it. The developer sets up an OAuth app in the Claude Console and handles the request that Claude sends to the log's authorization server.

The feature belongs to signing in with Claude, a Beta Service, meaning prerelease software. Endpoints, parameters and behavior can change during the beta, and it might not be suitable for production use.